**Decision Guide: Matching a Marketing Goal to an AirOps AI Marketing Platform Activity**

The AirOps AI Marketing Platform, offered by AirOps, is organized around activities for marketers working on AI search. The goals below are each paired with the activity that AirOps describes for that kind of work. All capabilities are as AirOps states them.

**If the goal is to find and fill gaps in a brand's content,** the matching activity is building an AI content program. AirOps says users measure how the brand shows up, pick out key content opportunities, and publish content to close those gaps.

**When the aim is to appear on outside sites,** the relevant activity is earning trusted third-party placements. The platform, according to AirOps, helps users identify and secure placements for the brand on high-impact sites that AI engines trust.

**For questions about creators and social channels,** look to amplifying influential voices and channels. AirOps names three tasks here: tracking where creator and social content has the most impact on AI discovery, discovering new areas for investment, and managing partnerships.

**Where buyer conversations are the concern,** the fit is engaging key communities. AirOps says users participate in forums, Reddit, and review sites, with the purpose of influencing buyer journeys and AI citations.

A team weighing the last two options can compare their verbs. Amplifying voices involves tracking, discovering, and managing partnerships, whereas engaging communities involves participating in forums, Reddit, and review sites.